**Interview question and model answer: a travel assistant that keeps breaking**

**Question.** A travel assistant built on the Claude API with `claude-opus-5-6` calls a flight search tool and hands its final answer to a parser. It fails now and then. How would you use structured outputs?

**Model answer.** I would first find out what is breaking, because structured outputs are two features aimed at two problems.

If the parser is failing, the symptoms are invalid JSON, missing fields, inconsistent types or other schema violations that persist despite careful prompting. Structured outputs were built for this situation, in which a single absent field can break the next step. JSON outputs, set in `output_config.format`, make the response follow a schema that I specify.

If the flight search is receiving invalid inputs, I would set `strict: true` on the tool. That setting is strict tool use, which guarantees schema validation on tool names and inputs.

**Follow-up.** *Wouldn't the response schema fix the tool inputs too?*

No. It applies to Claude's direct output only. Tool calls, tool results and thinking are not covered by it. That scope also means the schema leaves Claude free to think before it produces the structured final response.

**Follow-up.** *Suppose you enable both. What changes in your code?*

I can't assume what arrives. Claude might call the tool first, which appears as a `tool_use` block, or it might reply with the JSON in a `text` block. My handler would inspect the type of every block and parse JSON from `text` blocks only.